Subagent calls that wait on you are split across two streams in a Claude Managed Agents (beta) session with async tools and more than one thread. The call reaches the primary thread's stream immediately. A result that the server writes for it appears on the subagent's stream. When the server closes the call or you deny it, the primary thread's stream also gets a copy of the error result. That copy can precede the call's event, so don't start a call that already has a result. An archived subagent thread might produce no copy.